The investment committee meets tomorrow, and Olu, who manages a bond fund, must bring current values for every holding, a total risk picture, expected cash receipts and a few what-if cases. Doing this bond by bond would mean four separate exercises.

In the LSEG plugin for Claude, the Portfolio Review workflow combines them. The marketplace listing says it will "Price an entire bond portfolio, aggregate risk metrics, project cashflows, and run scenario analysis in one step." Each of Olu's four needs maps to one of those tasks, and the unit of work is the whole portfolio. That separates it from Bond Relative Value, a neighboring Fixed Income & Rates workflow that prices a single bond. Portfolio managers with active LSEG data entitlements are among the people the plugin is designed for.